A caption from Zoom Video SDK live transcription on Windows can be interim, final, or a revision of an earlier caption, according to the Zoom plugin's guide. Revisions of a previous result carry `ZoomVideoSDKLiveTranscriptionOperationType_Update`, and interim text that may still change carries `ZoomVideoSDKLiveTranscriptionOperationType_N`. Final text carries `ZoomVideoSDKLiveTranscriptionOperationType_Complete`, which the plugin's example compares against the type of a message `info` to set its `isFinal` flag:

```cpp
msg.isFinal = (info->getMessageType() == 
               ZoomVideoSDKLiveTranscriptionOperationType_Complete);
```